**Does Claude's PubMed connector only do keyword search? And what comes back for each paper?**

Keywords are one of four ways to search. With the PubMed connector, which links Claude to the U.S. National Library of Medicine's biomedical literature database, Claude can also look for articles by author, by journal, or with advanced query syntax. A plain request such as "Find recent studies about immunotherapy for melanoma" works too.

For each article, Claude can retrieve its metadata: the abstract, the authors, the publication date, citations and a link to the full article. That supports follow-up questions like "Who were the authors for that study?" or "When was that paper published?"